**Thinking aloud without the microphone cutting off**

Jonas rests his wrists by speaking his prompts to Claude Code. He pauses to think, and the recording used to end after 15 quiet seconds, so he filled the silences with noise words to keep it alive.

Tap-mode voice dictation, which records after a tap, now allows longer pauses. Claude Code 2.1.332 (November 25, 2026) changed it to keep the microphone on until 60 seconds pass without new words or 10 minutes elapse, up from 15 seconds and 2 minutes. At that point the text stays unsent, and the next tap adds to it. Dictation also stops when he sends the prompt, and it stops with a reason when he edits the prompt.

Voice dictation in the VS Code extension received the same limits: 60 seconds without recognized speech, or 10 minutes.